While moving a screenplay feedback service to `asyncio`, a developer starts writing a wrapper that reads each script from disk in a background thread before sending it to the Claude API. He wants file reads to stay asynchronous like the rest of the service.

The async client in the Anthropic Python SDK, `AsyncAnthropic`, does this itself. It uses the exact same file upload interface as the synchronous client, and when it receives a `PathLike` instance such as `pathlib.Path`, it automatically reads the file contents asynchronously:

```python
import asyncio
from pathlib import Path
from anthropic import AsyncAnthropic

client = AsyncAnthropic()


async def main() -> None:
    await client.files.upload(file=Path("/path/to/file"))


asyncio.run(main())
```

He can drop the wrapper and pass the path directly. The other accepted forms, a `(filename, content, content_type)` tuple and a `BinaryIO` file-like object, remain valid on the async client.